**Safety flags on the probe script**

`drop_block_probe.py` is a Python tool that resends captured Claude API conversations to measure preserved-thinking breaks, which are thinking blocks invalidated by edited history on models such as Claude Opus 5.5. It transmits only when `--yes` is on the command line. Invoked bare, as below, it prints its plan and stops.

```text
python3 shared/preserved-thinking-migration/drop_block_probe.py captures/
```

Two further flags, `--max-requests` and `--max-conversations`, limit how large a first run gets, which matters because each `/v1/messages` replay request is billed.